A cloud architect's developers reach Claude through a cloud provider connection, with the company's LLM gateway in the path, and they are pinned to one model. He would prefer not to rework the gateway's routing table or maintain a mapping entry, yet he wants Claude Code's treatment of that model to survive upgrades.

On a cloud provider connection, Claude Code offers another option: he can declare the pinned model's capabilities. This matters because a model ID that the installed version doesn't recognize runs on default assumptions for adaptive reasoning, the effort parameter, and the context window. Declaring the capabilities keeps those assumptions constant from one Claude Code release to the next. It takes the place of the two general methods, which are routing Anthropic model IDs at the gateway and adding a `modelOverrides` entry that maps the Anthropic model ID to an alias.